A nonprofit's admin dashboard sorts Claude projects alphabetically, and it crashes on rows where the name is missing. The developer's quick patch labels every nameless row as deleted, which upsets a colleague whose project still exists.

The rows come from `/v1/organizations/analytics/projects` in the Claude Enterprise Analytics API, the endpoint for the new projects experience, where a project is one ongoing conversation in which Claude coordinates related work. There, `project_name` is `null` in three cases: the project is private, it was deleted, or it has no name. A missing name alone does not indicate deletion.

Every row also includes `project_status`, whose value is `active` or `archived`, or `null` for a deleted project. The dashboard should use that field for its deleted label. A nameless row with a status of `active` or `archived` is private or unnamed, and it can be displayed by its `project_id`.